A Claude Doc, the document kind of Claude artifact, shows numbers as they were at the moment Claude pulled them. To see the latest figures in the doc, the user asks Claude again. When numbers need to stay current, the thing to request is a dashboard or a custom artifact that reads from the user's connected tools. Dashboards (Claude Data) and connecting an artifact to tools are available on paid plans: Pro, Max, Ultra, Team and Enterprise.